A pipeline's new build whose content scan did not finish is beyond the reach of the claude.ai retry, which, when available, handles just the waiting version, or the served one if nothing is waiting. The other path is to upload identical files as another version with a scan of its own, possible for organization-owned plugins in a `manual` marketplace. With both paths closed, support is the next contact, since the Claude Plugins API has no rescan request and its reads start no scan.